# Server Cards in the Model Context Protocol

A client normally learns about a Model Context Protocol (MCP) server by connecting to it. A Server Card lets the client learn enough first. Defined in SEP-2127 under the identifier `io.modelcontextprotocol/server-card`, it is a static JSON document with the media type `application/mcp-server-card+json`. It describes a remote MCP server well enough to connect to it before any protocol exchange has happened.

## What a card contains

The card states the server's name and version and lists one or more remotes. Each remote carries three kinds of information:

- a URL, which may include `{var}` templates to be filled in,
- the headers and variables that the remote needs,
- the protocol versions that it supports.

## Where cards are published

A single server makes its card available at its MCP URL with `/server-card` appended. A domain that wants to list several servers can publish an AI Catalog at a well-known path:

```
<mcp-url>/server-card
/.well-known/ai-catalog.json
```

## How much authority a card has

A card is advisory. It is a static file, while the connection reflects the server as it is running. If the card claims one version and the connected server reports another, the live value wins, and the same rule holds for every other disagreement.

## Tool support

The MCP Inspector's web client has worked with cards since version 2.21.0. It does three things with them: it imports a server from its card, it displays a connected server's card next to the live connection, and it checks how a card is hosted.